**Detecting cut-off process output in a Claude Code mod**

A Claude Code mod that runs a process with a lot of output receives at most 4 MiB of standard output and a separate 4 MiB of standard error. To tell whether text went missing, check `isStdoutTruncated` and `isStderrTruncated`, each of which is `true` when its stream was cut. Long-running work has a bound as well: 30 seconds under the default timeout, and never more than 10 minutes. These limits belong to the mods API method `$.process.run`.